Lucía's Python app expects finished research whenever Claude hands work to a helper agent. From the top-level agent she gets back only a notice that the job has started, while helpers that delegate further pause until they have an answer.

Both are the defaults of Claude Code's `Agent` tool when Claude leaves `run_in_background` out of the call, and they depend on who is calling.

When the main agent makes the call, the new agent runs in the background and the result has `status: "async_launched"`. When a subagent makes the call, it waits for the new agent. The exception is a new agent whose definition sets `background` to `True`, which runs in the background.

The waiting default for subagents applies from Python Agent SDK v0.2.169. Before that release, agents started by subagents also ran in the background by default. Lucía's code should branch on `status` before it looks for content.